An engineer writing unit tests for an auto repair estimate app needs a realistic token report for a request where the quick model starts an estimate, asks a stronger model once, and finishes.

With the advisor tool (Claude Messages API, beta header `advisor-tool-2026-03-01`), such a response can list three `usage.iterations` entries: the executor before the consult, the advisor, and the executor afterward. With cache fields omitted, it looks like this:

```json
{
  "usage": {
    "input_tokens": 1760,
    "output_tokens": 531,
    "iterations": [
      {"type": "message", "input_tokens": 412, "output_tokens": 89},
      {"type": "advisor_message", "model": "claude-opus-5-6",
       "input_tokens": 823, "output_tokens": 1612},
      {"type": "message", "input_tokens": 1348, "output_tokens": 442}
    ]
  }
}
```

A useful assertion is that the top-level fields sum only the two `message` entries: 412 + 1348 gives 1760, and 89 + 442 gives 531. The advisor's 823 and 1612 stay outside those totals because they are billed at the advisor model's rates.